A maintenance engineer has been loading equipment manuals into his Claude workspace for months. The pile is getting large, and he is considering splitting it in two or trimming the manuals by hand so that everything still fits.

If he's on a paid plan, classic Claude projects handle this growth themselves through Retrieval Augmented Generation (RAG). When the project knowledge, meaning the files uploaded to the project, approaches context limits, Claude enables RAG mode automatically. That expands capacity by up to 10x while maintaining response quality. He doesn't have to turn it on himself, and can keep adding manuals to the same project.

The condition is the plan. Enhanced project knowledge with RAG is available only on Pro, Max, Ultra, Team, or Enterprise. A free Claude account can create projects but doesn't get this expanded capacity.